**Amazon Bedrock Guardrails with Claude Code**

Amazon Bedrock Guardrails let you implement content filtering for Claude Code when it runs through Amazon Bedrock. Preparation happens on the AWS side: create a Guardrail in the Amazon Bedrock console and publish a version of it. If you use cross-region inference profiles, also enable Cross-Region inference on the Guardrail. You then apply it through a Claude apps gateway or through headers in the Claude Code settings file.